In a fleet where some devices still run a Claude Desktop version older than 19.9903.0, certain scopes should stay out of the local Microsoft 365 connector's configuration for now. Those older installations reject the entire connector entry when it lists one of them. The safe sequence is to finish updating every device and add the scopes afterward. Five scopes are affected: `User.Read.All`, `Notes.Read`, `Notes.Read.All`, `Notes.ReadWrite`, and `Notes.ReadWrite.All`, the last four being the OneNote scopes.